**Receiving one participant's camera over Zoom RTMS**

Only one individual participant video stream could be received at a time over Zoom RTMS when the partner-built Zoom plugin (anthropics/knowledge-work-plugins) wrote its March 2026 notes, and subscribing to another user replaced the earlier feed. Getting that feed takes two steps. The client declares `VIDEO_SINGLE_INDIVIDUAL_STREAM` in the video media handshake, then sends a signaling message carrying `user_id`, `subscribe: true` and `timestamp`. That message is `msg_type` 28, `VIDEO_SUBSCRIPTION_REQ`, and its reply is 29, `VIDEO_SUBSCRIPTION_RESP`. In the plugin's manual WebSocket example the payload has this shape:

```javascript
{ msg_type: 28, user_id: userId, subscribe: true, timestamp: Date.now() }
```